A general counsel reviewing a triage memo wants to understand the sequence of tests behind it so she can check the work. The use-case-triage skill in Anthropic's privacy-legal plugin (repository anthropics/claude-for-legal) follows a fixed order. If the description of the activity is vague, it clarifies the activity first. It then runs the house trigger check, which applies the company's own criteria for when a PIA (privacy impact assessment) is needed. Next comes the mandatory DPIA (data protection impact assessment) check, which applies if GDPR is in the company's regulatory footprint. The privacy policy conflict check runs last. The criteria, footprint and policy commitments for these checks come from the practice profile in `~/.claude/plugins/config/claude-for-legal/privacy-legal/CLAUDE.md`, so she can compare the memo against that file step by step.